Observable page behavior is the basis for judging the Core Web Vitals indicators LCP, FID/INP and CLS in one search engine optimization audit. That audit also hunts for 404s on internal and external links, redirect chains, mixed content on HTTPS connections, duplicate-content risks, and pages that ought to be indexed but may not be. It is the `/seo-audit` skill, part of the marketing plugin in Anthropic's GitHub repository anthropics/knowledge-work-plugins.